# Decision guide: a Code session or Code scheduled task is missing after an import

This guide applies to Claude Desktop on third-party (3P) after you import an export on a new device.

**Did the session run on an SSH host or in Windows Subsystem for Linux (WSL)?** It doesn't move. It stays on the old device, where you can still open it, and an SSH session's conversation is also saved on the host. Sessions that continue a host conversation picked with `/resume` are listed on the export's last screen. You continue them on the new device by resuming the session saved on the host.

**Is it one of the sessions that an import can't bring?** There are three kinds:

- The import's last screen lists the folder under **Folders with Code sessions that can’t be imported**.
- On Windows, the folder is on a mapped network drive.
- You started the session without choosing a folder. The last screen lists no folder for it.

For these, ask your administrator to copy your data.

**None of the above?** Copy the session's folder to the new device and trust it, import the same file again, and click **Import as my own**. Claude Desktop 5.1231.0 and later show the remaining folders on the last screen, under **Folders with Code sessions not imported yet**.

**Is the missing item a Code scheduled task?** On Windows, a task whose folder is on a mapped network drive doesn't move, so ask your administrator to copy your data or create the task again. Otherwise, copy and trust its folder, then import the file again. If the task is still missing, create it again.